Every current model is served through the Messages API, Anthropic's recommended interface since 2023, and code moving to the Anthropic Python SDK v1 needs to use it. The older interface is absent from v1: there are no `anthropic.HUMAN_PROMPT` or `anthropic.AI_PROMPT` constants, no `Completion` or `CompletionCreateParams` types, and no `client.completions.create()` method for `/v1/complete`. Together these made up the SDK's support for the legacy Text Completions API.